**knowledge-synthesis skill: handling conflicting information**

The knowledge-synthesis skill belongs to the enterprise-search plugin in Anthropic's knowledge-work-plugins GitHub repository. Its rule for disagreeing results reads: "Always surface conflicts rather than silently picking one version." An illustrative example shows the pattern. A chat discussion on Jan 10 suggested GraphQL, Sarah's email on Jan 15 confirmed REST, and a design doc updated Jan 15 reflects REST. Each item is listed with its date. The answer then says the most recent sources indicate REST was the final decision, while noting that the earlier chat discussion explored GraphQL first.